**Q: I put `{tenant_id}` in my remote URL in server.json. Where do I describe that placeholder for the MCP Registry?**

Declare it in a `variables` object inside the same `remotes` entry, next to `type` and `url`. The MCP Registry (currently in preview) calls these placeholders URL template variables, and the object is keyed by variable name, so `{tenant_id}` in the URL corresponds to the key `tenant_id`:

```json
{
  "type": "streamable-http",
  "url": "https://{tenant_id}.analytics.example.com/mcp",
  "variables": {
    "tenant_id": {
      "description": "Your tenant identifier (e.g., 'us-cell1', 'emea-cell1')",
      "isRequired": true
    }
  }
}
```

Here the variable has a `description` and is marked with `isRequired` set to `true`. Users supply the value when they configure the server, and the URL template resolves to their endpoint.